**Q: Max size of one Claude message batch?**

A single batch in the Message Batches API, which processes Messages API requests asynchronously at half price, holds up to 100,000 requests or 256 MB. Check your workload against both numbers. Short prompts tend to run into the request count first, while requests carrying long documents or images can reach 256 MB with far fewer than 100,000 entries. When a job goes over either limit, split it across several batches. For example, 250,000 short classification requests need at least three batches, each submitted through `POST /v1/messages/batches`.